Five Claude API SDKs need a search for per-request header tweaks before a move to API version `2026-10-21`: Python, TypeScript, Go, PHP and Ruby. Any call that overrode or stripped the key header is now aimed at the wrong place, since the key has moved to `Authorization` as a bearer value. An override in Python, TypeScript, Go or PHP adds a second key beside the client's instead of substituting it. The header name to look for in the codebase is `X-Api-Key`.